**Q: What happened when someone at Anthropic asked Claude Tag to fact-check its own draft?**

Anthropic's August 28, 2026 article describes one case. Hema Thanki, on the product marketing team, had Claude draft customer collateral through Claude Tag, the product that lets people tag @Claude in Slack threads. She then asked, "@Claude, is everything in this doc factual and correct?" Claude sorted the document's claims into two groups: those verified against public documentation and those that were its own framing. It flagged the second group for sign-off by the product lead. Thanki then supplied two official resources with relevant information, and Claude rewrote one section to match the approved wording in them.